Olu is writing a check that compares an agent's search location with a list of his logistics company's depots. Before he can compare anything, he needs to know how the country and time zone are written: as full names, as codes or as offsets.

The `anthropic_beta_agent` data source of the Anthropic Terraform provider (public beta) defines the formats. It retrieves a Claude Managed Agents agent, and the read-only block `tools.agent_toolset_20260401.configs.web_search.user_location` holds the approximate user location for localizing search results. There, `country` is a two-letter ISO 3166-1 country code in uppercase. `timezone` is an IANA timezone identifier, for example "America/Los_Angeles". The other two fields are names: `city` is a city name, and `region` is a region or state name. All four are Strings. Olu therefore converts his depot list to uppercase two-letter country codes and IANA identifiers before comparing.